**Q: Someone mentioned that the Claude Code team wrote up how they use Artifacts internally. Who wrote it, and what does it cover?**

That is "How the Claude Code team uses Artifacts," an article by Kevin Martin published on claude.com and dated December 16, 2026. An artifact, in the article's sense, is anything Claude makes for you. The piece starts from the observation that some artifacts serve a purpose for a short time while others become lasting tools a team comes back to. It explains how the Claude Code team tells those two kinds apart, gives examples of each, describes how routines (tasks Claude runs on a schedule) and live data keep the lasting ones current, and covers what to save from short-lived ones before discarding them.